**Application-set wait limit after `end_turn`**

The application's own wait limit bounds how long a Claude API tool loop waits for async tool results once Claude has ended its turn with calls still running. The developer picks the value, and it should be longer than the slowest tool takes. When the limit passes, the application ends the calls that are still running.